Code Review, Claude Code's pull request review feature, reads `CLAUDE.md` project instructions from two places: the repository root, and the parent directories of each file that the pull request changes. An `AGENTS.md` file can go in those same directories. It can sit next to a `CLAUDE.md`, or it can be in a directory that has no `CLAUDE.md`.